**When a rule can't switch to `agent_id`**

Some token-verifying services may be unable to match on `agent_id`, the recommended claim. For a self-hosted Claude Managed Agents upgrade from 0.17.0 or earlier, such a rule needs two patterns. One is the current value. The other is the new release's form, which finishes with `/issuers/<tenant>/agent/<agent-id>` and normally has `default` as the tenant. Covering both keeps a deny rule from lapsing silently when the agent token's `sub` claim changes format.